Anyone who wants Claude to pull live internet content into a chat should check which model the conversation uses. Two Haiku models qualify (Haiku 4.5 and Haiku 5.5), as do three Sonnet models (Sonnet 4.6, Sonnet 5 and Sonnet 5.5), five Opus models (Opus 4.6, Opus 4.7, Opus 4.8, Opus 5 and Opus 5.5) and three Fable models (Fable 5, Fable 5.1 and Fable 5.2). These are the models that support Claude's web search feature. Team and Enterprise accounts also depend on an Owner or Primary Owner turning it on for the organization first.